**Command-line walkthrough: one morning of a claude.ai chat, newest message first**

Suppose you want the messages created in one chat between 08:00 and 12:00 UTC on April 10, 2026. The Compliance API's Get chat messages endpoint handles this for Claude Enterprise organizations. It needs a Compliance Access Key with `read:compliance_user_data`; an Admin API key gets 403 Forbidden.

```bash
curl --fail-with-body -sS -G \
  "https://api.anthropic.com/v1/compliance/apps/chats/claude_chat_01H5CWunD7RpVJ5bHa8RCkja/messages" \
  -H "x-api-key: $ANTHROPIC_COMPLIANCE_ACCESS_KEY" \
  -H "anthropic-version: 2026-10-21" \
  --data-urlencode "created_at.gte=2026-04-10T08:00:00Z" \
  --data-urlencode "created_at.lt=2026-04-10T12:00:00Z" \
  --data-urlencode "order=desc"
```

The two bounds use `gte` and `lt`. The operators `gt` and `lte` are also available, and all four work on `updated_at.*` as well as `created_at.*`. For `order`, the alternative to `desc` is `asc`.

Start reading the response at the top, where the chat describes itself: `id`, `name`, `created_at`, `updated_at`, `deleted_at`, `href`, `model`, `organization_uuid`, `project_id`, `user` and `tags`. Below these comes `chat_messages`, an array whose sort key is `created_at`.

Messages can list files. A sample user message describes its upload in `files` with six fields:

```json
{
  "id": "claude_file_01UaT9wBcDfGhJkLmNpQrSv7",
  "filename": "dashboard_mockup_v1.pdf",
  "mime_type": "application/pdf",
  "size_bytes": 482133,
  "md5": "56367e4d2705cc9c025ad07424e944f0",
  "created_at": "2026-04-10T08:09:10Z"
}
```

The sample assistant reply describes a tool-made file in `generated_files` with five fields, the same set minus `created_at`:

```json
{
  "id": "claude_gen_file_01TbR8wAcCeFhJkLnPqStUvX",
  "filename": "requirements_summary.csv",
  "mime_type": "text/csv",
  "size_bytes": 2048,
  "md5": "89968669461d95416549937168269d6b"
}
```